**Q: Am I right that the model-update skill in anthropics/financial-services wants estimates tied back to what the company actually reported before any forecasting starts?**

You are. Among its important notes, the skill tells Claude: "Always reconcile your estimates to the company's reported figures before projecting forward". The order is explicit, with reconciliation first and projection afterward.

A second note concerns labeling. The model-update skill has Claude note any non-recurring items and state whether the estimates are GAAP or adjusted. GAAP stands for generally accepted accounting principles, so the note asks Claude to make clear which of the two bases the estimates use.